`period_to_date_spend` is the Spend Limits API field that reports a Claude Enterprise member's spend so far in the period, returned next to the cap by `GET /v1/organizations/spend_limits/effective`. It can read `"0"` even for an active member. The spend reading is sometimes temporarily unavailable, and in that case the field shows `"0"` and the API does not return an error. Treat the value as informational.